A named event is one of two styles of server-sent event (SSE), the other being a data-only event, which has no event name attached. Claude API version `2023-06-01` introduced a new streaming format in which all events became named events rather than data-only events. The switch covered every event in the stream, not a subset of them.